**Q: Debugging an odd answer from my agent. It's a Claude Managed Agents session with async tools on, and I assumed that the agent reads each tool result itself. Wrong?**

A: That assumption doesn't hold once async tools (beta) are enabled. In such a session the agent writes short scripts that call its tools, and a tool's result is delivered to the script that made the call. What the agent reads is the script's output.

So there is a step between the tool result and the agent, and the event stream doesn't expose it: no session event shows a script, and none shows a script's output. You still get the usual types of events for a call that runs, so you can follow the tool calls themselves, but not the script around them.